`SIGTERM` and `SIGKILL` are the POSIX signals involved when a Model Context Protocol (MCP) client has to forcibly terminate a stdio server process; termination typically escalates from the first to the second. On Windows, POSIX signals are not available, and clients can use `TerminateProcess` or Job Objects. Under specification version 2026-07-28, this step comes after the client has closed the server's input stream and the server has not exited within a reasonable time.